A hydrologist watched the app fail while it was working on a file named after her field site, and she asked a colleague whether the file name or the error text would turn up in whatever got sent about the failure. Neither does.

The Claude Science desktop app redacts each error report on the member's computer before sending it to the error-reporting service Anthropic uses. Error messages are removed, and code locations outside Claude Science's own code are blanked. Reports contain no conversation content, research data, file contents, or file paths. They also carry no usernames, account identifiers, or organization identifiers. The redaction happens without any step from the member.

This applies to the standalone app, which has closed; Claude Science is now in Claude. Access ended on December 16, 2026, and on January 8, 2027 for Enterprise.